**Claude Enterprise user management in the Admin API: which calls need a beta header, and what can an audit key read?**

*It's a beta, so I assumed every request carries the header.*

Only some do. In the Admin API's user management beta for Claude Enterprise (claude.ai) organizations, launched July 14, 2026, requests about groups and custom roles require this header:

```
anthropic-beta: ce-user-management-2026-07-13
```

Requests about members and invites take no beta header. As for the audit key, an Admin API key with the `read:org_audit` scope can also call every user-management `GET` endpoint, so a script that only reads user-management data can run with that scope.